**Key policy identity on Claude Platform on AWS**

A team building a fleet-maintenance assistant is setting up on Claude Platform on AWS. Their developer copies a key policy template from an earlier Claude Platform project and goes looking for the Anthropic organization ID to fill in.

On this product the policy names something else. Customer-managed encryption keys (CMEK) let a key in your own key management service wrap the data keys that Anthropic uses to encrypt stored data. Ordinarily that key carries the Anthropic organization ID, which ties it to the organization. On Claude Platform on AWS, the key policy names your AWS account instead of your organization ID.

The developer should write the policy around the team's AWS account and set aside the organization-ID approach from the old template. The scope is the same as on Claude Platform: the key protects a workspace, and one key can serve several workspaces.